A test for parallel tool use, meaning several tool calls in one Claude API response, takes three steps in the Python SDK: send a prompt that benefits from multiple tools, filter `response.content` for `tool_use` blocks, and check for more than one. `ANTHROPIC_API_KEY` must be set in the environment.

```python
client = Anthropic()

tools = [
    {
        "name": "get_weather",
        "description": "Get the current weather in a given location",
        "input_schema": {
            "type": "object",
            "properties": {"location": {"type": "string"}},
            "required": ["location"],
        },
    },
    {
        "name": "get_time",
        "description": "Get the current time in a given timezone",
        "input_schema": {
            "type": "object",
            "properties": {"timezone": {"type": "string"}},
            "required": ["timezone"],
        },
    },
]
messages = [
    {"role": "user", "content": "What's the weather in SF and NYC, and what time is it there?"}
]

response = client.messages.create(
    model="claude-opus-5-6", max_tokens=1024, messages=messages, tools=tools
)
tool_uses = [block for block in response.content if block.type == "tool_use"]
print(len(tool_uses) > 1)
```